The `setup.skip` value in the Claude Enterprise MCP tunnel chart needs attention at two points of an Argo CD deployment. For the initial sync, change it to `false` if you reused values that set it to `true`. With the **Your own CA** certificate option, set `setup.skip: true` after that first sync and sync a second time. Omitting this second step means later setup runs on Argo CD can give running pods a certificate that the tunnel doesn't trust. Continue when the pods are Ready.